Before his colleagues start asking Claude to work on their delivery platform, Tomasz, who writes the team's internal handbook, wants an exact inventory of the actions Claude would have available. A general description isn't enough for him; he needs the names.

The Harness plugin's listing in the Claude marketplace supplies them. The plugin provides 11 tools, each beginning with the prefix `harness_`:

- `harness_list`
- `harness_get`
- `harness_create`
- `harness_update`
- `harness_delete`
- `harness_execute`
- `harness_search`
- `harness_diagnose`
- `harness_describe`
- `harness_status`
- `harness_schema`

Tomasz can copy those eleven names into the handbook as the Harness plugin's tool set. The set includes `harness_create`, `harness_update`, `harness_delete` and `harness_execute` alongside `harness_list`, `harness_get` and `harness_search`, and the listing states that Claude acts directly on Harness.